# Decision Guide: Which Part of the zoom-cobrowse-sdk Skill Fits the Goal?

The `zoom-cobrowse-sdk` skill, part of the partner-built Zoom plugin for Claude in anthropics/knowledge-work-plugins, is a reference for the Zoom Cobrowse SDK, which provides collaborative browsing between a customer and a support agent. The skill indexes its documents by what a developer is trying to do.

**If the goal is annotation tools,** the relevant initialization settings are `allowAgentAnnotation` and `allowCustomerAnnotation`.

**If sensitive data should stay hidden from agents,** the setting to read about is `piiMask`.

**If agents should control the customer's page,** a feature called remote assist, the skill points to `remoteAssist`.

**If the session needs custom PIN codes,** two places apply: the BYOP (Bring Your Own PIN) example and `enable_byop` in the JWT authentication guide. The same BYOP example is also cited for developers who integrate through npm rather than the CDN.

**If a page refresh must be handled,** the auto-reconnection example and the session-recovery portion of the session lifecycle guide cover it.

**If a session will not connect,** the skill recommends the common-issues guide, the error-code guide and the `session_error` event.

These documents live under the directory `cobrowse-sdk/`. At its top level, `SKILL.md` is the entry point and `get-started.md` is the step-by-step setup guide. The lifecycle and JWT guides sit in `concepts/`, together with the two roles pattern and distribution methods. Working examples, BYOP and auto-reconnection among them, are in `examples/`. Settings, API, event and error references go in `references/`, beside crawled copies of Zoom's official docs. Finally, `troubleshooting/` holds common issues, error codes, CORS and CSP, and browser compatibility.